**VideoDB in the Claude Marketplace**

VideoDB is a plugin listed in the Claude marketplace that brings video work into Claude. Its listing covers video editing, transcripts, summaries, clips, highlights, Shorts and Reels, subtitles and video search. When the plugin answers a question, summarizes a video or translates text, the result comes from VideoDB's hosted AI models.

The plugin is made of two kinds of parts. Six skills each describe a family of tasks: screen-recorder, transcribe-video, vertical-shorts-and-reels, video-clips, video-editor and video-search. Seven slash commands are typed directly by the user: `/clip`, `/find`, `/setup`, `/shorts`, `/subtitles`, `/summarize` and `/transcript`. Usage lines in the listing show a command with the plugin's name as a prefix, as in `/videodb:clip`.

Behind these parts sits the VideoDB server. The marketplace listing states that the server uploads media, creates shareable playback and download links, switches collections between public and private, and sends webhook alerts and feedback. The same description says that the server can permanently delete media, collections and analysis data. Two of these actions therefore affect who can reach a video (shareable links and the public or private setting of a collection), and one removes material permanently.

The listing also says how work is paid for. Processing uses account credits, and GPU sandbox compute uses account credits as well.